**Q: Claude API, thinking plus tools. How do I give Claude one target for the whole job, across all the calls?**

Use a task budget. It gives Claude a target for the turn. Here a turn means the full tool loop: it begins after the user's input, continues through every user message that carries tool results, and finishes when Claude delivers its full response.

`max_tokens` can't fill this role, because it limits each request separately. Take a weather question that needs two requests, one in which Claude calls `get_weather` and one in which it reads the result and answers. `max_tokens` governs each of those requests on its own, while the task budget is the target Claude has for both together.